# Pinning in `ant apply`: versions, commits and values sent as written

`ant apply` (`ant` CLI 1.30.0 or later) turns files into Claude API resources, and those files often refer to other resources. How a reference gets updated depends on how it is written.

## Relative paths follow each run

A relative path points at another file in the project. For agents and skills, `ant apply` pins the reference to the version it has just applied. Edit a skill or `agents/reviewer.md`, run the command once, and everything that references the edited resource is updated in that run. Under `skills`, a glob such as `../skills/*` covers several skill directories at once.

Paths also work as a key inside an object. In this deployment frontmatter, the `access` key is kept:

```yaml
resources:
  - path: ../memory_stores/review-notes.yaml
    access: read_write
```

## GitHub URLs stay on one commit

A skill can come from another repository, through a URL of the form `https://github.com/<owner>/<repo>/tree/<branch>/<dir>`. A directory of Anthropic's open-source `anthropics/skills` repository is one example. `ant apply` downloads the directory and uploads it, pinned to the commit it resolved. Although the URL names a branch, later commits on that branch are not picked up until you run with `--upgrade`. A private repository requires `GITHUB_TOKEN` to be set.

## IDs reach resources outside the project

For a resource that the files don't manage, write its ID: `agent_...` for an agent or `skill_...` for a skill.

## Everything else passes through

A value that fits none of these forms goes to the API exactly as you wrote it. `{type: anthropic, skill_id: xlsx}` in an agent's `skills` list is such a value.